**Steps to invite someone to a Claude chat?**

On claude.ai on the web:

1. Open the chat and click "Share" in the upper right corner. If that button isn't visible, click the arrow beside the chat's title and choose "Share session" or "Share chat."
2. Under People with access, type one or more email addresses.
3. Click "Send."

Claude caps how many people you can invite in one day. When you reach the cap, the share dialog shows a message, and you can try again later. On Team and Enterprise plans, addresses outside your organization can be invited only if an admin has turned on Share chats externally.